Only one of the two YAML files in the MCP tunnels quickstart (Claude Platform, research preview) refers to the tunnel's domain, and the Windows PowerShell commands quote the files differently. `config/mcp-proxy.yaml` includes `$env:TUNNEL_DOMAIN` and is built from an `@"..."@` here-string. `docker-compose.yaml` is built from an `@'...'@` here-string. The closing lines of the two commands are, in that order:

```powershell
"@ | Set-Content -NoNewline -Encoding ascii -Path config/mcp-proxy.yaml
```

```powershell
'@ | Set-Content -NoNewline -Encoding ascii -Path docker-compose.yaml
```

Both files are saved as ASCII by the same cmdlet, `Set-Content`, with the `-NoNewline` switch.